# Pull and push: two ways of receiving paginated results in Java

Paginated Claude API results can reach application code in two directions with the Anthropic Java SDK. The application can pull pages itself, or the SDK can push items to a callback. Listing message batches illustrates both.

## Pulling pages

Manual pagination puts each fetch under the caller's control. After `BatchListPage page = client.messages().batches().list();`, the code processes `page.items()`, then asks `page.hasNextPage()`. A `false` answer ends the loop. A `true` answer is followed by `page = page.nextPage()`, and the cycle repeats.

## Receiving pushed items

The asynchronous client works with callbacks. Its `list()` call yields a `CompletableFuture<BatchListPageAsync>`, and `autoPager()` on that page produces an `AsyncStreamResponse`. Passing a lambda such as `batch -> { ... }` to `subscribe` is the shortest way to consume it. Code that must also learn when the stream ends, or whether it failed, passes a handler with two overridden methods:

```java
CompletableFuture<BatchListPageAsync> pageFuture =
    client.async().messages().batches().list();

pageFuture.thenAccept(page -> page.autoPager().subscribe(new AsyncStreamResponse.Handler<>() {
    @Override
    public void onNext(MessageBatch batch) {
        System.out.println(batch);
    }

    @Override
    public void onComplete(Optional<Throwable> error) {
        if (error.isPresent()) {
            throw new RuntimeException(error.get());
        } else {
            System.out.println("Finished");
        }
    }
}));
```

`onNext` receives each batch. `onComplete` receives an `Optional<Throwable>` that holds the error after a failure and is empty otherwise. `AsyncStreamResponse` is imported from `com.anthropic.core.http`. Developers who prefer futures can instead write `.subscribe(...).onCompleteFuture().whenComplete((unused, error) -> ...)`.